Which scheduled runs can a Claude Enterprise reviewer expect to find among cloud sessions? The answer depends on the kind of task. If it is a Cowork scheduled task, including one created in the unified Claude experience, its cloud runs are retrievable. If it is a Claude Code cloud scheduled task, most runs are not returned. The place to look is the remote session list, which belongs to the Compliance API's remote session endpoints, the family that returns sessions running in Anthropic-managed cloud environments.